**Making every remaining claim checkable by a person**

For a reviewer to verify each statement in a model's answer, each statement needs matching text from the input document. One way to get there is to let the model answer, then instruct it to locate a supporting quote per claim and withdraw whatever has no such quote. Claude Academy's Introduction to Evals course names this technique "cite back to the document" and lists it among five standard ways to make unsupported answers, or hallucinations, rarer.